Amara, an infrastructure architect at a logistics firm, sketches a relay box for her agents. Every server would report changes in one style, and the relay would translate them for clients that cannot use that style. She wonders why the protocol did not standardize on this.

The Model Context Protocol Events extension considered and rejected that approach. SEP-3415 (created 2026-10-05, Final) explains that defining one delivery mode and letting proxies synthesize the rest would force an always-on, trusted intermediary into every deployment that does not fit the chosen mode, which is most of them. That intermediary would hold cursors (resume positions) and webhook secrets.

Events instead defines poll, push and webhook directly, so Amara's clients can use `events/poll`, `events/stream` or `events/subscribe` where an event type supports them. The choice may be revisited if real deployments converge on a subset.